**Our agency is mostly Windows laptops. I set Allowed network hosts and Allowed workspace folders in Claude for Government, so will those fence in the shell commands Claude runs in a Code session?**

Not on Windows. Code sessions in Claude Desktop have no operating-system-level sandbox there, and neither **Allowed network hosts** nor **Allowed workspace folders** confines what shell commands can reach, read, or change. The commands run directly on the device, governed by the permission mode the user selects for the session and by your agency's own endpoint and network controls. **Allowed workspace folders** still has a narrower effect: when configured, it decides which folders a Code session can start in and limits Claude's file reading and editing tools.